**From an `elst_` list ID to a `uprof_` profile ID**

One request turns an eligibility list ID into a user profile, the record that identifies an end customer to Anthropic. A platform offering Enterprise Frontier Safeguards (EFS) on Amazon Bedrock names the customer, cites the list under the `efs_edc_20261119` key with type `list` to attest that the customer appears on it, and stores the returned `uprof_` ID. The Python SDK method is the beta `client.beta.user_profiles.create`:

```python
import anthropic

client = anthropic.Anthropic()

profile = client.beta.user_profiles.create(
    name="Example Co",
    policy_attestations={
        "efs_edc_20261119": {
            "type": "list",
            "eligibility_list_id": "elst_011CZkZEw1jJdr7oATSiWoB2",
        },
    },
    betas=["platform-efs-attestation-2026-11-05"],
)

profile_id = profile.id
```